The Community Impact Guidelines in the Code of Conduct of anthropics/claude-code-playground are what community leaders follow when determining the consequences for any action they deem a violation. They have four numbered levels: 1. Correction, 2. Warning, 3. Temporary Ban and 4. Permanent Ban. Each level is written as a pair, with a Community Impact describing the behavior and a Consequence describing the response.